**The `skills` field in a Claude Code subagent**

`skills` is a frontmatter field of a Claude Code custom subagent that lists skills by name. At startup, Claude Code injects the full content of each listed skill into the subagent's context, stopping after the first 32 distinct names. The subagent therefore begins with domain knowledge and doesn't need to find and load those skills while it works.

```yaml
---
name: api-developer
description: Implement API endpoints following team conventions
skills:
  - api-conventions
  - error-handling-patterns
---

Implement API endpoints. Follow the conventions and patterns from the preloaded skills.
```